**The `thread` field: `create` and `continue`**

The `thread` field controls Claude API message threads (beta flag `message-threads-2026-08-12`). Type `create` goes on the first request, which sends the full `system` prompt and `messages` history as usual. Type `continue` goes on each later request, together with `previous_message_id`, the ID of the previous response. A continuing request contains only the new message, since the thread already holds the system prompt and earlier turns. Because the creating call still uploads everything, only later calls see savings. In Python:

```python
first = {"system": system, "messages": history, "thread": {"type": "create"}}
later = {"messages": [new_message], "thread": {"type": "continue", "previous_message_id": previous.id}}
```